**Per-request limits of strict tool use**

Strict tool use in the Messages API has three caps, as of October 2026, and each is counted across all tools in a request. One request can hold at most 20 strict tools, meaning tools with `strict: true`. Across those tools it can hold at most 24 optional parameters. It can also hold at most 16 parameters that use `anyOf` or a type array. A nullable field, such as `str | None` in a Python Pydantic class, generates that kind of parameter and counts toward the 16.